A catering company's menu planner needs a Stop button. Customers sometimes realize halfway through that they described the wrong event, and the developer wants to halt Claude's work without throwing the session away.

In Claude Managed Agents (beta), the menu is an outcome: a deliverable set by a `user.define_outcome` event, which a grader scores against a rubric. The Stop button should send a `user.interrupt` event. This pauses the current outcome, marks it `result: "interrupted"` and leaves the session `idle`.

From there the app has two choices. It can send a new `user.define_outcome` describing the correct event, or it can send a `user.message` for a conversational turn. One exception applies: if the session is paused at its session budget when the interrupt arrives, the interrupt is accepted and ignored, and the outcome stays active.